Pattern 4 in "Retrieve Meeting Details and Subscribe to Events", a use-case guide of the partner-built Zoom plugin for Claude, is real-time media events. It pairs the plugin's skills as `zoom-rest-api` → `rtms`. The guide says this pattern fits bot-based transcription, recording and AI analysis, and it is the fourth of the five patterns listed there.